# Reference card: the `status` object of an EFS bucket on Amazon S3

With Enterprise Frontier Safeguards (EFS, in beta), a workspace can use a customer-owned bucket, and the Admin API describes an Amazon S3 bucket's state in a `status` object. The Python SDK fetches one bucket by ID, authenticating with the credentials used to set up customer-owned storage:

```python
client = anthropic.Anthropic()

storage = client.beta.organization.external_storage.retrieve(
    "estrg_01SDCCSbTxrXDpWc1phhtcfK"
)

print(f"status: {storage.status.type}")
```

The printed value is one of four lifecycle types, and the type determines which other fields accompany it:

| `status.type` | State | `healthy`, `last_checked_at` | `removal_started` |
| --- | --- | --- | --- |
| `pending_configuration` | Registered but not activated yet | No | No |
| `available` | Activated, with no workspace using it | Yes | No |
| `active` | One or more workspaces are set to use it | Yes | No |
| `draining` | Unused now, used by a workspace earlier | Yes | Yes |

`healthy` reports whether the bucket passed its latest check. `last_checked_at` gives the time of that check. `removal_started` becomes `true` once a delete has begun.

In the Claude Console these four types appear as **Needs setup**, **Ready**, **Active** and **Draining**, in that order. The Console has six labels in total, and the remaining two have no type of their own. **Failed last check** appears when an `available` or `active` bucket has `healthy` set to `false`. **Deleting** appears when a `draining` bucket has `removal_started` set to `true`.

One caution applies to `healthy`: it can stay `true` after a bucket stops working, because a daily check that reaches no result leaves it unchanged.